Before any posts get made, a florist wants to know what she has to decide and hand over. She has a loose idea about peonies and a sale, but nothing written down.

In the worked example for the canva-creator skill in Anthropic's small-business plugin, the input is a brief produced by the content-strategy skill and approved by the owner. The sample boutique's brief lists what to push hard (linen summer dresses, trending +22% MoM) and what to hold steady (accessories). It names a seasonal opportunity, the back-to-school transition with an Aug 15 pivot, and an offer: buy 2 dresses, get 1 accessory free, June 1–July 31. It also sets the channels (Instagram feed, Instagram story, Facebook feed), the cadence (3× per week, Mon/Wed/Fri, 10 AM ET) and the voice: "Warm, conversational, light humor. No corporate copy." Those seven items give the florist a checklist.